`incident-investigate`, a skill of the claude-tag-oncall plugin for @Claude in Slack, is invoked anywhere in an incident channel, or in the team's monitoring channel by replying in the alert's thread. Prompts are usually one short sentence, such as "@Claude investigate why the site is down" or "@Claude is this alert real?". The skill expands these rather than expecting a detailed brief. Pasting an alert, monitor or dashboard link and asking what's going on works too.